# Updating an organization webhook endpoint in the Claude API

A webhook endpoint is an HTTPS destination that receives event deliveries. In the Claude API, an organization webhook endpoint belongs to the organization as a whole rather than to one of its workspaces, and it is represented by the `BetaOrganizationWebhookEndpoint` object. The feature is in beta. Organizations with HIPAA readiness enabled cannot use it, and other organizations can use it only after Anthropic has turned it on for them.

An existing endpoint is modified with the Update Organization Webhook Endpoint operation:

```
POST /v1/organizations/webhooks/{webhook_endpoint_id}
```

The update is partial. The API changes the fields that appear in the request body and leaves every other field as it was, so renaming an endpoint does not require resending its URL or its event list. Each request needs the header `anthropic-beta: webhooks-2026-10-07`, and one sent without it returns `404`.

The body accepts five parameters, none of them required:

| Parameter | Purpose |
|---|---|
| `url` | The HTTPS URL that deliveries are sent to, with a minimum length of 1 |
| `name` | A short label for the endpoint |
| `description` | Notes about the endpoint |
| `enabled_events` | The event types to deliver |
| `state` | `"disabled"` or `"enabled"` |

Two of these need care. A list in `enabled_events` replaces the whole set of event types, although an empty list leaves the set unchanged. A `state` of `"disabled"` stops deliveries, and events that happen while the endpoint is disabled are never delivered.

A body such as the following changes the label and nothing else:

```json
{"name": "key-alerts"}
```